# How to Install a Claude Code Plugin from a Session

A plugin bundles Claude Code components such as skills, subagents, hooks and MCP server configs into one install. These steps take place inside a running Claude Code session.

**1. Find the plugin.** Open the Discover tab, which lists the plugins on your marketplaces (the shared sources that plugins resolve through). Search the list and pick one.

**2. Install it by name.** If you know the name, type the install command directly:

```
/plugin install github@claude-plugins-official
```

Nothing is installed yet at this point. The command opens the plugin's details first, so that you can review it and choose a scope.

**3. Read the details.** Claude Code shows what it is going to install and estimates the context cost. It also warns plainly that Anthropic doesn't control what is inside third-party plugins. A plugin runs code on your machine with your privileges, so give this step real attention.

**4. Check the summary.** After installing, Claude Code prints a short summary with one of two outcomes. Either the plugin is already active in this session, or the summary mentions `/reload-plugins`, and Claude Code runs that reload for you.

**5. Force the reload only if warned.** One case needs your input. The reload may warn that your next message would re-read the whole conversation. To activate the plugin anyway, run:

```
/reload-plugins --force
```

**6. Manage it later.** The plugin panel shows everything an installed plugin added. The same panel is where you manage the plugin and where you uninstall it.